**`matchDeniedModels()`**

`matchDeniedModels()` is an alpha function in the TypeScript Agent SDK that requires v0.3.323 or later. It reports which entries of `models` a `deniedModels` list blocks. The result's `denied` array has one Boolean per model, `true` when a list entry blocks that model. Its `warnings` array flags ignored input and entries that block more or less than they appear to. A `false` is not proof that the model is allowed, since Claude Code also checks aliases and model overrides.

```typescript
function matchDeniedModels(
  models: readonly string[],
  deniedModels: readonly string[] | undefined
): Promise<{ denied: boolean[]; warnings: string[] }>;
```